Lena, an apprentice refrigeration technician, is stuck twice in one chapter. The cooling cycle diagram never moves, and a later paragraph describes a valve assembly with no picture at all.

Both problems suit the inline visuals that Claude draws within a chat answer. For a concept with moving parts, such as a cycle, a cascade or an ordered sequence, a static diagram shows only one frame. Lena can ask, "Walk me through one pass of the cooling cycle. I want to see what happens at each stage," and get an interactive, step-by-step version.

For the paragraph, she pastes the text and writes, "Here's a passage I can't picture. Draw what it's describing so I can see it." Claude draws the structure, sequence or shape that the words refer to. This works on claude.ai web and the desktop apps, on all plans in beta, though not on mobile yet.